When a live chat conversation or a support ticket in Chatway needs an answer, or someone wants a reply drafted, the WooCommerce Customer Support by Chatway plugin for Claude has a skill for the task. It writes the reply from the conversation history and the user's Chatway knowledge base, and it can send the reply as well as draft it. That skill is `chatway-ai-reply-assistant`.